ClinicalTrials.gov results posting is part of the publication and data sharing policy in Anthropic's clinical-trial-protocol skill, which drafts preliminary trial protocols. The skill says results are posted per 42 CFR Part 11, if applicable, within 1 year of the primary completion date. The posting includes participant flow, baseline characteristics, primary and secondary outcome measures, and adverse events.